**Reading an agent log with gaps in the reasoning**

A log from a tool-calling agent on Claude Sonnet 5.5 might show thinking on the opening request and none on a later request that merely handles a tool's output. That pattern is expected in the Claude API. Follow-up requests that only process tool results are free to proceed without thinking, however the token-spending level is set. Raising that level, the `effort` parameter, makes thinking more likely and longer in general, yet such follow-ups can skip it at every level.